**When the Claude Cookbook RAG judge failed an answer**

Claude 3.5 Sonnet, serving as the LLM judge in the Claude Cookbook retrieval augmented generation (RAG) guide of July 2, 2024, compared generated answers with reference answers and rejected those that omitted a critical piece of information. Accuracy in the rest of the answer did not save it. One generated answer correctly described tool_use deltas as partial JSON strings and text deltas as simple text updates, yet the judge marked it incorrect because it never mentioned the delays that can occur between tool_use streaming events.